Activities missing from a window-polling pipeline, with nothing signalling the loss, can result from windows that end before indexing has caught up. After the lower bound `created_at.gte` moves beyond those activities, subsequent windows cannot bring them back. On Claude Platform's Compliance API Activity Feed the documented indexing lag is 1 minute, a figure to treat as firm, and Security posture activities may need more time than that. The setting at fault is an upper bound, `created_at.lt`, placed too near the current time.